**Letting Cowork use members' own Chrome**

*Our people want Claude to work in their regular Chrome browser during Cowork tasks. I've clicked around the admin settings and can't find anything about it. Where is it hiding?*

The feature is Claude in Chrome. On Team and Enterprise plans where Chat and Cowork are separate options, an owner goes to **Organization settings > Capabilities** and finds **Browser access**. If that isn't shown, select **Claude in Chrome** in the settings menu instead.

The organization setting isn't enough by itself, because members also need the extension installed. Claude in Chrome is separate from the browser built into the desktop app, and you can enable either one without the other.